A cache read price of $0.03 per million tokens, alongside $0.25 for input, $0.30 for cache writes and $1.25 for output, belonged to Claude 3 Haiku when Anthropic announced prompt caching. At the higher end, $1.50 for cache reads, $15 for input, $18.75 for cache writes and $75 for output, each per million tokens, were the prices of Claude 3 Opus. The context window was 200K for each of the two models.